**Q: Drawing up an architecture that depends on MCP tunnels, and the plan is to host it on Claude Models on Google Cloud (Anthropic managed). Any blockers?**

Yes, one that affects the design directly: MCP tunnels are not supported on Claude Models on Google Cloud (Anthropic managed). The platform, which Anthropic operates, generally offers what the first-party Claude API offers, but MCP tunnels are one of its listed exceptions. The status is a plain "no". That differs from features marked beta, and from unconfirmed ones such as Managed Agents webhooks, where a test might show that they work.

When a platform lacks a feature, you have two routes: use the first-party Claude API surface, or pick an approach that doesn't need MCP tunnels.